**I've been through the trade, wallet, Smart Money and forecast tools in Polywhaler's Claude plugin. What else is in there for markets and everything left over?**

Eight more tools appear in the Polywhaler plugin for Claude. Five start with `list_`: `list_markets`, `list_crypto_markets`, `list_outcomes`, `list_insider_events` and `list_oracle_editions`. Three start with `get_`: `get_black_swan_status`, `get_active_methodology` and `get_usage`. Black Swan is the name of Polywhaler's tail-risk radar.

All eight are read only, and each call counts as one request against the Polywhaler account's daily API quota. Don't read the name `list_insider_events` as an accusation: Polywhaler says that a high trade score, its 0 to 100 reading of one Polymarket buy, is not evidence of insider trading.